Courses, learning paths, lectures and labs each have a search tool named after them in one Claude plugin: `search_courses`, `search_learning_paths`, `search_lectures` and `search_labs`. A further tool, `get_course_curriculum`, brings the total to five. This set of five is what the Udemy Business plugin lists under Tools on its page in the Claude plugin marketplace.